**Q: My understanding is that Anthropic's internal analytics agents have to check defined metrics before going anywhere else. True?**

True. According to the June 2026 article from Anthropic's data team on self-service analytics with Claude, the agents are structurally required to use the semantic layer first. The requirement comes from an instruction in a skill, which in Claude Code is a folder of markdown the agent reads on demand. The semantic layer holds the compiled metric and dimension definitions. When a question maps cleanly to a defined metric, the agent calls a function and gets one number, and it is the same number that every other surface in the company produces.